**Looking up one Workspace by its ID in the Claude API**

A developer who holds the ID of a Workspace and wants to read that Workspace's details sends an HTTP GET request to the organization's workspaces route, with the ID as the final path segment:

```
GET /v1/organizations/workspaces/{workspace_id}
```

The Claude API calls this operation Get Workspace. It belongs to the beta organization workspaces endpoints, and the answer describes the one Workspace whose ID appeared in the URL.